**Q: New to the riv2025-long-horizon-coding-agent-demo codebase. If I need to allow another shell command, run git, call GitHub or read a secret, are there helpers I'm supposed to use?**

There are, and the onboarding guide for Anthropic's Long-Horizon Coding Agent Demo names one for each job:

- Shell commands: `ALLOWED_BASH_COMMANDS` in `src/config.py` is the canonical allowlist, and new commands get added there.
- Git: always use `GitManager` in `src/git_manager.py`, not raw subprocess calls.
- GitHub: all API calls go through `GitHubIssueManager` in `src/github_integration.py`.
- Secrets: use `get_secret()` in `bedrock_entrypoint.py` for all Secrets Manager fetches.

Since the repository is archived, its README also advises reviewing the command allowlist against your own threat model before deploying to any account that holds real workloads or data.